The note that Claude writes before a tool call has two possible forms in a thinking-enabled tool loop on the Claude API. It can arrive as text. It can also arrive as thinking, which is the case when the note is a progress update. In the illustrated output of Anthropic's inventory agent, running `claude-opus-5-6` with adaptive thinking, the note prints as text:

```text
[text] I'll start with the product record.
[tool_use] MUG-7
```